Four former classmates compare notes after each sets up the same contracts assistant. One works at a large firm, one in a company's legal department, one at a legal aid clinic and one at a state agency. Their escalation questions were all different.

That is by design in the cold-start-interview skill of Anthropic's Commercial Counsel plugin (`commercial-legal`, in anthropics/claude-for-legal), which adapts those questions to the practice setting:

- Midsize and large firms are asked about the approval chain, billing thresholds and who signs off above the user.
- In-house teams are asked about the escalation matrix, who the GC/CLO (general counsel or chief legal officer) is, and when something goes to the business.
- Legal aid offices and clinics are asked who supervises and when a matter goes up to the supervising attorney.
- Government lawyers are asked about the approval chain inside the agency or office.